**How much an MCP server must remember about polling clients**

A server can answer a poll for events without any memory of the calls before it, because the client sends the event name, the arguments and the cursor each time. Some server SDKs may still keep short-lived helpers: a poll-lease table for lifecycle hooks, or a ring buffer holding recent events of emit-only types. Such state is rebuildable, unnecessary for a reply, and promised to no client. This self-contained design is how SEP-3415 (MCP Events extension, Final, created 2026-10-05) specifies `events/poll`.